**Q: Opening lines for FAQ and known issue articles in /kb-article?**

The `/kb-article` skill in Anthropic's customer-support plugin gives an opening sentence formula for knowledge base articles, so that each one begins by restating the problem or task in plain language. An FAQ article, which is a quick answer to a common question, opens with "[Question in the customer's words]? Here's the answer." A known issue article, which documents a known bug or limitation with a workaround, opens with "Some users are experiencing [symptom]. Here's what we know and how to work around it." In the first pattern the placeholder takes the customer's own phrasing of the question, and in the second it takes the symptom that users experience.